An advertisement under Rule 206(4)-1, the Marketing Rule, is defined in the Claude for Financial Advisors SEC compliance checklist (rules as of July 2026) through several tests. One test covers a direct or indirect communication that goes to more than one person and offers advisory services to prospective clients or private fund investors, or offers new or additional advisory services to current clients or private fund investors. Another test covers any compensated testimonial or endorsement, whether the compensation is cash or non-cash.